**New to this. For a no-gap update of a Claude Enterprise MCP tunnel on Docker Compose, do I start the second project first and edit afterward? And what about newer images?**

Edit first. Step one of the no-gap method, in which a second Compose project starts before the first stops, is changing the files in `config/` in the install's deployment directory. Skip it if the edits are already made.

New images follow a separate path. Begin with the "Upgrade to a new release" procedure, which verifies and prepares the release and sets the images before sending you to the no-gap steps.

One caution applies: the first project reads the same files when it restarts. If a later check on the new project fails, undo or correct the edit immediately.